**So if Rampify finds an SEO problem, it edits my code and fixes it automatically, right?**

No, Rampify does not make the change itself. The Rampify plugin for Claude turns its findings into feature specs, which are descriptions of a change that your AI coding tool can implement. You or your coding tool make the edit. Commits can be linked back to the specs, which ties the code change to the finding behind it. Rampify then checks the change with its next scan of your site.